A junior analyst updating forecasts after a company's earnings is unsure how many years to cover and which lines to show. The report template in the earnings-analysis skill, inside the earnings-reviewer plugin of Anthropic's financial-services repository, sets the minimum: the current year and the next year. For the current year the table has Old, New and Change columns, and for the next year a single New Estimate column. In the template these are FY2024E and FY2025E, where E marks an estimate.

The rows run from revenue, broken out by segment, to gross profit and gross margin, EBITDA and EBITDA margin, and operating income and operating margin. Net income follows, then EPS on both an adjusted and a GAAP basis, and finally the P/E and EV/EBITDA multiples. The table closes with `Source: [Firm Name] estimates`.